**How do I reverse the sort on a Claude API list, and does that affect paging?**

Set the `order` query parameter to `asc` or `desc`. It controls the sort direction, and it exists only on list endpoints that support sorting. It does affect paging. A `page` cursor, the opaque value that you take from an earlier response to fetch an adjacent page, is valid only with the `order` it was created with. A cursor from an `order=desc` response belongs in another `order=desc` request, not in an `order=asc` one. Keep the same `order` on every request while you walk through a list, and when you change direction, begin again without the old cursor.